After approving a member's request for a higher spend limit through the Claude API, a client can inspect the configured limit in the response. One nested object holds its `id`, `amount`, `currency`, `period`, `scope`, `is_enabled`, `auto_raise`, `created_at` and `updated_at`, and a scope of `{"type": "user", "user_id": "user_01WxYzAbCdEfGhJkMnPqRsTu"}` shows that the cap belongs to a single user. In the beta Approve Spend Limit Increase Request response, that nullable object is `spend_limit`, tagged `"type": "spend_limit"`.